**So the people behind RileyBot aren't pitching it as a replacement for teachers, correct?**

Correct. Adam Webster, the architect of RileyBot, a Claude-powered learning assistant for K-12 students, said, "This isn't about taking jobs—it's about filling huge gaps in education." Anthropic's case study identifies those gaps: many schools struggle to find qualified teachers for subjects like physics and computer science, while others face budget constraints that limit individual support. Webster sees AI as part of the solution. He also said today's children will never know life without AI, and that there is a responsibility to introduce them to it in a way that teaches good habits and shows what responsible AI use looks like.